Work in a Zoom Phone CRM integration can be divided between server and browser. On the server side, OAuth token handling stays server-only through `next-auth` callbacks, and API routes read the session token before calling the Phone APIs. In the browser, Smart Embed appears in its own iframe sidebar component, and a client-side listener picks up its message events. These four patterns come from Zoom's CRM-Sample repository, and the phone skill of the Zoom plugin for Claude lists them as useful patterns it adopted in `crm-sample-validation.md`.